# Risk register for scripts that call the `ant` CLI

Each entry names a behavior of `ant`, the Claude API's command-line tool, that can send more than a script's author intended.

**Risk 1: a document reads local files.** `ant` expands quoted `@` paths in stdin documents (JSON or YAML on standard input) and in structured flag values such as `--message`. Typical uses are `system: "@./prompts/researcher.txt"` and `data: "@./scan.pdf"`. A stdin document can point at any file that you can read, and the contents go into the request. *Mitigation:* run only documents whose origin deserves the same trust as your own command line.

**Risk 2: fields go out that no flag mentions.** The CLI merges a stdin document with the flags. Flags take precedence where the two overlap, but every other field is sent, including nested ones without a matching flag. *Mitigation:* read the whole document, not only the command.

**Risk 3: headers spread to other tools.** `ANTHROPIC_CUSTOM_HEADERS` (latest version of `ant`) adds HTTP headers to requests. After an `export`, Claude Code, SDK-based programs and other programs in that terminal that read the variable send them too. *Mitigation:* set it per command, and inspect the outgoing headers with `--debug`.

**Risk 4: two credential headers at once.** The CLI normally sends the key in `Authorization`. A proxy or gateway that requires `X-Api-Key` is served by adding `X-Api-Key: <key>` to `ANTHROPIC_CUSTOM_HEADERS`. *Mitigation:* unset `ANTHROPIC_API_KEY` and `ANTHROPIC_AUTH_TOKEN` so that `Authorization` isn't also sent. A command run with `--profile` ignores the `X-Api-Key` line unless you pipe a key or token to it.